Can a developer working with `claude-mythos-preview` extend Claude with reusable packages of instructions, scripts and templates? Yes, and the answer is the same for the other listed Mythos models, `claude-mythos-5`, `claude-mythos-5-1` and `claude-mythos-5-2`. Fable users are covered on `claude-fable-5`, `claude-fable-5-1` and `claude-fable-5-2`. Each of these Mythos and Fable model IDs appears among the models that support Agent Skills.